**Q: I maintain our Claude Enterprise member and role list by hand in a spreadsheet because I thought no API exposed it. Still true?**

No. For Claude Enterprise organizations, the Claude Compliance API serves directory and configuration data. It can enumerate linked organizations, members, roles, and directory groups, and it can read the effective settings, meaning the settings in force, for each organization.

A Claude Enterprise tenant has one parent organization with two kinds of linked organizations: claude.ai organizations and Claude Console organizations. If your key covers the parent, the directory endpoints (organizations, users, roles, and groups) return data from every linked organization of either kind. You'll need a Compliance Access Key with the relevant scope, and each request must include the `anthropic-version` header.